"How much more can we send next minute?" asks the on-call engineer of a grocery delivery app, whose substitution helper just got a 429 from the Claude API during a regional rollout. The error code is `ramp_limit_exceeded`, and the team has been guessing at a safe pace.

The error marks a ramp limit, which caps how fast an organization's token usage on a model can grow. The permitted increase above the recent per-minute peak is called the step. The error message usually states three values: the current ramp limit, the step, and the rate limit.

To recover, the engineer first holds traffic at a level where requests succeed, then raises it by no more than one step per minute. The step varies by model and can change, so a value noted from an earlier incident or another model may be wrong now.